A platform that needs to see which versions of an eligibility list exist, read a single version, or fetch a version's file has one GET operation for each job in the Claude API, provided Anthropic has approved that platform for this. The operations are named List Eligibility Lists, Get Eligibility List and Download Eligibility List. Together they make up the Eligibility Lists endpoints of the beta User Profiles area, and every path begins with the same prefix:

```
/v1/user_profiles/eligibility_lists
```